A text adventure game uses Claude as its narrator. To keep long sessions short, the backend replaces the early chapters of the conversation with a one-paragraph recap. It also regenerates the system prompt and tool list whenever the player enters a new area. After a migration to a Claude model with preserved thinking, some Claude API requests fail with a 400 error.

On models with preserved thinking, three kinds of change cause trouble: editing earlier messages, rebuilding the system prompt or tools, and summarizing earlier turns in place. Each one invalidates every later thinking block (the parts of assistant turns that carry Claude's thinking), and the request can get a 400 error.

The game does two of the three. The developer should stop both, keep the history append-only, and use mid-conversation system messages and server-side context management instead.